An academic support tutor, Ms. Okafor, is telling her students what to collect before they set up Anthropic's law-student plugin. She wants a checklist that matches what Claude will ask for.

The materials intake in `/law-student:cold-start-interview` opens with one request, made once: paste or link anything you've got. Claude then walks through four categories, capturing what the student has:

1. **Outlines:** past outlines, flashcard decks, and how the student outlines (format, depth, rules-only or rules plus cases).
2. **Graded work:** graded essays with professor feedback, old papers, graded midterms or practice exams.
3. **Exam prep materials:** old exams, current syllabi, reading assignments or casebooks, MBE question sets with answer explanations, and bar prep course outlines for students at that stage.
4. **Class specifics:** anything a professor has said about what they emphasize, and study group outputs the student trusts.

The skill says more is always better for downstream skills.